Among the first things an attacker with model-assisted code analysis will find are shared service-account passwords, embedded credentials and static API keys. The remedy is to swap such long-lived secrets for tokens from an identity provider that expire quickly and have narrow scope. A team can begin with just its most widely shared credential, placing it in a managed secrets store, which every major cloud offers, and rotating it to force progress on the others. This advice is Anthropic's, from "Preparing your security program for AI-accelerated offense."